**Q: Once I reject a proposed key match in `data-consolidate`, it stays rejected and I'm not asked again. Have I got that right?**

You have. Under the `data-consolidate` skill in Claude for Manufacturing, a rejected normalization, meaning a proposed rule for matching two spellings of a key, stays unmatched and is not re-proposed. Approval is equally final as far as asking goes: a rule already on the profile's `### Approved normalizations` list shows as **APPROVED** and is never asked again. When no decision is pending at all, the skill tells Claude to say so in one line and to lead with the real next action.